An async call on the Claude Messages API is made by how the application answers it, with no edit to the tool's definition. The first answer is a `tool_result` block with `status` set to `"running"`:

```json
{ "type": "tool_result", "tool_use_id": "toolu_01", "content": "Started job 12. The tests are still running.", "status": "running" }
```

A second `tool_result` block for the same call follows later:

```json
{ "type": "tool_result", "tool_use_id": "toolu_01", "content": "227 passed, 1 failed: test_login" }
```

One addition to the request is required. The wait tool has to appear in `tools`, declared as `{ "type": "wait_20261101", "name": "wait" }`.